**Retrieve first, then update the model**

Before switching a Claude Managed Agents (beta) agent to another model, fetch the agent and note how it is configured. Sending only the new model ID resets everything stored alongside the old ID, which can include the effort level (`effort`), the fast mode setting (`speed`) and the inference location pin (`inference_geo`). Include each one you still want in the update. The reset happens because the new value overwrites, in full, the field these settings live in: `model`.